**Q: I've written MySQL for years and just started on BigQuery. Am I right that going back one day is still `DATE_SUB(date_col, INTERVAL 1 DAY)`?**

Yes. BigQuery and MySQL use that same expression in the SQL dialect reference that comes with the data-context-extractor skill in Anthropic's data plugin. The other dialects write the subtraction differently:

```
BigQuery, MySQL        DATE_SUB(date_col, INTERVAL 1 DAY)
Snowflake              DATEADD(DAY, -1, date_col)
PostgreSQL/Redshift    date_col - INTERVAL '1 day'
Databricks/Spark SQL   DATE_SUB(date_col, 1)
```

Snowflake adds a negative amount with `DATEADD`, and PostgreSQL/Redshift uses the minus operator with a quoted interval. Databricks/Spark SQL shares the function name `DATE_SUB` with BigQuery and MySQL, but the reference passes it a plain number, `1`, in place of an `INTERVAL` expression.